Chidi leads a small team whose Windows app already pulls camera frames from fitness coaching sessions. Management wants the coach's workout-plan screen captured too, and he is estimating whether that means learning a whole new set of interfaces.

In the Zoom Meeting SDK, as the Zoom plugin's Windows guide (anthropics/knowledge-work-plugins) describes it, both kinds of capture use the same two interfaces. `IZoomSDKRenderer` is the object that subscribes to a user, and `IZoomSDKRendererDelegate` is the app's implementation that receives frames in `onRawDataFrameReceived`. The data type and source differ: video capture uses `RAW_DATA_TYPE_VIDEO` and comes from a webcam, while share capture uses `RAW_DATA_TYPE_SHARE` and comes from a screen, window or app. The share version looks like this:

```cpp
err = createRenderer(&g_shareRenderer, g_shareDelegate);
err = g_shareRenderer->subscribe(userId, RAW_DATA_TYPE_SHARE);
```